A research assistant app runs long chains of tool calls, and its conversations grow very large. Its author, Tomás, relied on a setting in the Python tool loop that shortened the history from his own process by making an extra call for a summary. After upgrading the Anthropic Python SDK from `0.x` to version 1, that setting no longer exists.

Compaction means summarising a conversation to shrink it. Version 1 removed client-side compaction from the beta tool runner, `client.beta.messages.tool_runner()`: both the `compaction_control=` argument and the `CompactionControl` dict are gone. Server-side compaction takes its place. It summarises the conversation inside the API instead of with an extra client round-trip.

Tomás deletes `compaction_control=` and any `CompactionControl` references. He then passes `betas=["compact-2026-01-12"]` and a `context_management` argument holding an edit of type `compact_20260112`, whose trigger threshold must be at least 50,000 tokens.